When your own code executes a tool on behalf of a Claude agent, that code should inspect the call's outcome first and run the tool only afterward. This applies to custom tools in the Claude Managed Agents beta, because your application runs them itself. The outcome comes from a permission policy, the same control that decides which calls can run for the agent toolset and for toolsets backed by MCP servers.